Before a travel agency lets its staff install an add-on for managing Bing advertising in Claude, the agency's IT administrator wants to know who stands behind it. The Claude marketplace answers part of that question with a field called the developer tier. For Microsoft Ads by Markifact, the plugin made by Markifact for creating, managing and reporting on Microsoft Ads (Bing Ads), the tier shown is Verified. The marketplace defines the label this way: "Verified plugins come from developers whose identity Anthropic has verified." The administrator can therefore note that Anthropic has verified the identity of this plugin's developer. The definition speaks of the developer's identity, and the listing offers a "Learn more" link beside it for further detail.